A test engineer named Devraj wants to hand-write one HTTP call that asks a locked-down Model Context Protocol (MCP) server which tools it offers. He already holds an access token but is unsure what else the call should contain.

Under MCP protocol version 2026-07-28, an example authorized request is a `POST` to `/mcp` with a JSON-RPC body:

```http
POST /mcp HTTP/1.1
Host: mcp.example.com
Authorization: Bearer <access-token>
Content-Type: application/json
Accept: application/json, text/event-stream
MCP-Protocol-Version: 2026-07-28
Mcp-Method: tools/list

{
  "jsonrpc": "2.0",
  "id": 1,
  "method": "tools/list",
  "params": {
    "_meta": {
      "io.modelcontextprotocol/protocolVersion": "2026-07-28",
      "io.modelcontextprotocol/clientInfo": {
        "name": "ExampleClient",
        "version": "1.0.0"
      },
      "io.modelcontextprotocol/clientCapabilities": {}
    }
  }
}
```

The token travels in the `Authorization` header with the `Bearer` scheme. In this example `tools/list` appears twice, in the `Mcp-Method` header and as the body's `method`. The version `2026-07-28` also appears twice, in the `MCP-Protocol-Version` header and inside `params._meta`, next to the client's name, version and an empty capabilities object.